**Q: We're building a CI job to review MCP tools that come with a UI. Since there's a visual part, does the entire review have to run in a browser?**

Only one part of it does. Tools that carry a UI widget are called MCP Apps, and for an automated reviewer, whether a CI job or an agent, the MCP Inspector work splits in two. Use the Inspector's CLI (`mcp-inspector --cli`) for every check that returns JSON, such as probing the app's security posture with `--app-info` or getting the tool's full result payload with `--format json`. Open a browser only to inspect the rendered widget, which the web Inspector (`mcp-inspector --web`) displays.